# Symptom lookup for a self-hosted Claude Managed Agents server

Start from what you observed, then read across. Every row describes a Claude Managed Agents server that you host yourself. A worker is what you deploy to poll a `self_hosted` environment for work.

| What you see | Likely cause | Response |
| --- | --- | --- |
| The agent works from only part of a custom tool's text | Long text in a custom tool result was cut, and no warning was given | Trim the result to what the agent needs |
| A session ended after a big document or search result arrived | The content didn't fit the model's context window | Send smaller documents and search results |
| The model read an error where MCP output should be | The MCP tool result was over 8 MiB | Keep results within the limit |
| MCP tools are missing from a session | A connection failed, and some failed connections get no retry | A new session might be needed to restore the tools |
| An agent lost access when its OAuth token expired | The token endpoint's host isn't allowed, so refresh couldn't happen | Allow that host |
| A worker's tool result drew a `400` error | The result has a `url` source for an image or document | Remove the `url` source from worker results |
| The model has a link but not the picture | The server isn't calling the Claude API directly, without a model gateway | Use `base64`, or `text` for a document |
| A scheduled run came late or didn't happen | Runs of scheduled deployments can be late or skipped | Review when runs are late or skipped |

Scheduled deployments have a second limit on a self-hosted server: what they can use is restricted. Check those restrictions before you schedule an agent.